**Q: How does Anthropic describe the change in workplace AI between 2024 and 2025?**

Anthropic's Claude Cowork deployment guide, "Deploying Claude across your organization," says "The trajectory has been fast." In its account, using AI at work in 2024 meant interfacing with a chat window. In 2025, Claude Code put an agent at the command line, the text interface developers use to run commands, and developers started delegating hours of work at a time. The guide places the next step in 2026, when Claude Cowork brings that same capability to the desktop for everyone else at a company.